**`GET /v1/organizations/analytics/cost` for Claude Code, one row per identity**

The cost endpoint of the Usage and Cost Analytics API (beta) reports per-user Claude Code cost when two parameters are combined. `products[]=claude_code` keeps only Claude Code spending, and `group_by[]=actor` splits that spending by the identity behind each request. The beta and `anthropic-version` headers are required on every call.

```bash
curl --globoff "https://api.anthropic.com/v1/organizations/analytics/cost?\
starting_at=2026-09-01T00:00:00Z&\
ending_at=2026-10-01T00:00:00Z&\
products[]=claude_code&\
group_by[]=actor" \
  -H "anthropic-version: 2026-10-21" \
  -H "anthropic-beta: analytics-usage-cost-2026-08-24" \
  -H "x-api-key: $ANTHROPIC_API_KEY"
```